**A refusal comes back even though `fallbacks` is set**

A Claude API request can set `fallbacks` and still end in a refusal, with the remaining entries never tried. Two causes involve capacity: the next model is overloaded or rate limited, or the workspace sets its rate limit to 0. Two involve the refusal category, which is either excluded or has no model under default routing. The last two are a stream with a tool-use block still open and a declined compaction summary. These are cases where server-side fallback (beta), the API's retry of refused requests on another model, doesn't run. Schema requests add further ones.